Before her team adopts the design plugin from Anthropic's knowledge-work-plugins repository, Hana, a design manager, is drawing up an inventory. She wants to know which kinds of software the plugin can be linked to, so she can match each one against what the company already uses.

The plugin defines six connector categories. Each has a placeholder, written with two leading tildes, which plugin files use to stand for whatever tool the user connects in that category:

- Chat: `~~chat`
- Design tool: `~~design tool`
- Knowledge base: `~~knowledge base`
- Project tracker: `~~project tracker`
- User feedback: `~~user feedback`
- Product analytics: `~~product analytics`

Hana's inventory needs six rows. Because the plugin describes workflows by category and not by product, she can fill each row with any tool that has an MCP server, the connector type the plugin uses, in that category.